**Porting a storage script from Python to Rust**

Moving an Enterprise Frontier Safeguards (EFS, beta) customer-owned storage script from the Python SDK to the Anthropic Rust SDK calls for two adjustments. Error handling that searched the error's text for `error.details.error_code` no longer works, since in Rust that text has no response body; the replacement is the `error_code()` method on the API error. The Admin API methods themselves also need enabling, which is done by running `cargo add anthropic --features admin`.